**Preparing MCP authorization code for a stricter issuer rule**

Teams building MCP authorization servers or clients can make a coming change easier by sending and checking the issuer parameter today. What the 2026-07-28 Model Context Protocol authorization specification recommends for servers (SHOULD) is expected to become a requirement (MUST) in a later revision. Until that revision spells out the upgrade path, a client's decision to reject a response for lacking the parameter continues to depend on `authorization_response_iss_parameter_supported` in the server's metadata. The parameter concerned is `iss`, from RFC 9207.